**Q: I'm new to Claude Managed Agents and I'm reading the session's events. Which one should I watch to find out that a request was declined? I was looking for something with "refusal" in the event name.**

Watch for `session.status_idle`. That event is how Claude Managed Agents reports a refusal in a session. The name makes sense once you know the sequence: a refusal ends the turn, the session goes idle as a result, and the idle event tells you about it.

Put your refusal handling in the code that processes `session.status_idle` events. There, the turn counts as refused if `stop_reason.type` is `refusal` or if `stop_details.type` is `refusal`. Check both fields, since one of them can be the only indication.